For an ELISA or other plate reader run, a flat table locates each reading with `plate_id` and `well_position` and describes it with `sample_type` and `sample_id`. Results go in `absorbance`, `absorbance_unit`, `concentration` and `concentration_unit`, with `dilution_factor` and `cv_percent` after them. The final columns are `analyst`, `measurement_datetime` and `instrument_serial_number`. Together these thirteen make up the standard plate reader / ELISA set for flattened ASM JSON in the instrument-data-to-allotrope skill's flattening guide, found in the Bio-Research plugin of Anthropic's knowledge-work-plugins repository.